With an API key stored in `ANTHROPIC_API_KEY`, one shell command fetches a single skill version directly from the Claude API. Set `SKILL_ID` to the skill's unique identifier and `VERSION` to a version ID or `latest`, then run:

```bash
curl https://api.anthropic.com/v1/skills/$SKILL_ID/versions/$VERSION \
    -H 'anthropic-version: 2026-10-21' \
    -H "Authorization: Bearer $ANTHROPIC_API_KEY"
```

The key travels as `Authorization: Bearer`, and the endpoint being called is Get Skill Version.